**Q: `reply` tool in the Claude Code Discord plugin: arguments, limits, return value?**

The `reply` tool sends a message to a Discord channel. It takes `chat_id` and `text`, plus two optional arguments. One is `reply_to`, a message ID, which gives native threading. The other is `files`, which holds absolute paths of files to attach, with a maximum of 10 files at 25MB each.

The tool chunks the text automatically, and any files are attached to the first chunk. It returns the ID or IDs of the messages that it sent.